**Getting matcher counts into the debug log**

Sometimes the standard Claude Code debug log says too little about how hooks were matched to an event. Extra lines are available, such as the counts of hook matchers and entries on query matching, and they appear once the log level is raised. The setting that does this is `CLAUDE_CODE_DEBUG_LOG_LEVEL`, with the value `verbose`:

```bash
CLAUDE_CODE_DEBUG_LOG_LEVEL=verbose claude --debug-file <path>
```